Retrying a cleanup job is safe for the archive steps that it already finished: on Claude Platform, archiving a Workload Identity Federation (WIF) service account, issuer or rule that is already archived simply succeeds, because the Admin API treats archiving as an idempotent soft delete. A job that wants to confirm the result afterward will not find those resources in an ordinary list call, which hides them. To see them, it adds the parameter `include_archived=true` to the list request.